A graduate student, Tomás, is exposing a lab's calculation scripts to an AI client and wants to write the smallest valid description of each script before polishing anything. Under the Model Context Protocol (MCP) 2026-07-28 schema, each callable action is a `Tool` object, and only two of its fields are mandatory: `name`, a string, and `inputSchema`, the JSON Schema for the parameters. This definition is enough to start:

```json
{
  "name": "calculate_sum",
  "inputSchema": {
    "type": "object",
    "properties": {
      "a": { "type": "number" },
      "b": { "type": "number" }
    },
    "required": ["a", "b"]
  }
}
```

Six more fields are optional, and Tomás can add them later: `title`, `description`, `icons` (an array of `Icon`), `outputSchema`, `annotations` (of type `ToolAnnotations`) and `_meta` (of type `MetaObject`). He cannot drop `name` or `inputSchema` from any tool.